An office manager at a small veterinary clinic, Tomás, is putting together a lunchtime talk for his coworkers about working with AI. A friend mentioned a method built on four words that all begin with D, and Tomás can remember only one of them.

The method is the 4D Framework, taught in the Claude Academy resource "AI Fluency for small businesses". Its four parts are:

- Delegation
- Description
- Discernment
- Diligence

The resource uses these four parts to help small business owners and staff build practical AI collaboration skills, which matches the audience at the clinic. To prepare his talk properly, Tomás can open the collection "Claude for small business" on Claude Academy and pick "AI Fluency for small businesses", the first item listed under "Start here". There he can learn how the four parts apply to everyday business tasks.